To learn whether a particular Claude model can run with no thinking at all, check through the Models API on Claude Platform. The question has to be asked model by model, because the ability to run without thinking belongs to some models and not to all of them. It is one part of a broader pattern: the Claude API's thinking configuration differs from one model to the next.